Some cleanup after a classic project delete has to happen in claude.ai, done by a specific person. When a Claude Enterprise organization calls the Compliance API's Delete project on a classic project (`is_coordinated: false`, a bundle of chats), one type of item survives and has no delete endpoint anywhere in that API. The item is the Cowork scheduled task, and its owner is the one who can delete it.